**`getTemplate`, `getAllTemplates`, `registerInstance` and `getInstance`**

These four methods belong to `ActionsManager`, the TypeScript class for one-click actions in the email-agent demo of anthropics/claude-agent-sdk-demos (Actions Specification v2). `getTemplate(id)` returns one template's config, or `undefined` for an unknown ID, while `getAllTemplates()` returns every loaded config. `registerInstance(instance)` saves an action instance, meaning a template that the agent has filled in with parameters, under its `instanceId`. `getInstance(instanceId)` fetches it again or gives `undefined`.

```typescript
getTemplate(id: string): ActionTemplate | undefined
getAllTemplates(): ActionTemplate[]
registerInstance(instance: ActionInstance): void
getInstance(instanceId: string): ActionInstance | undefined
```